**Moving to a new cloud mid-quarter**

A fleet-maintenance company is shifting its mechanic's assistant from the Claude API to Google Cloud. Its operations lead asks whether the scripts that collect Anthropic's notices about flagged messages have anywhere to run after the move.

Those notices are Safety Cases, and the scripts use the Safety Cases API, part of the Compliance API. It's available on three platforms: the Claude API, Claude Platform on AWS, and Claude Models on Google Cloud (Anthropic managed). On each one it supports the Messages API, with beta status, for all models. The destination therefore needs to be the Anthropic-managed Google Cloud offering for the assistant's Messages API traffic to stay supported. The lead should also record in the migration plan that the Safety Cases API is in beta on every model, whichever of the three platforms the company uses.